A business student writing about automation in health insurance wanted one documented case of a company using AI agents for real commercial deals, with a date and authors she could cite. She found it in Anthropic's article "How Curative is building a national provider network with agents on Claude," published November 10, 2026, by Camy Pearson and Michael Segner. It belongs to the series "How startups build with Claude," which highlights how startups are transforming their industries with AI.

The article describes how the health insurer Curative built a hierarchy of agents on Claude to sign contracts with medical providers about 50 times faster than its team did in 2025. For her technology paragraph, she noted the stack it lists for Curative: the Claude Platform, Claude Code and a bespoke claims system.